Copying a five-level comparison loop from one Claude model to another calls for a check on which levels the second model has. For a model that lacked both of the top two, the Python tuple of levels would shrink to this:

```python
("low", "medium", "high")
```

The rule is to drop whichever levels the model is missing and keep the rest. These values belong to the Claude API's effort setting, which governs token spend per response, and the two limited to certain models are `xhigh` and `max`.